Not having a tax number on hand does not have to hold up the creation of a Claude Console organization. Even for an address that is eligible for tax purposes, where sign-up displays a place to type the number, completing it is a choice, because the tax or VAT ID field is an optional one. The ID can be supplied after sign-up instead.